**I added the `anthropic` crate to my Rust project and want to list our organization's members. Is there extra setup, and how does paging work?**

One setup step is needed. The Rust SDK puts the Admin API (the Claude Platform endpoints that manage your organization) behind a Cargo feature named `admin`:

```bash
cargo add anthropic --features admin
```

With the feature on, the member list call is:

```rust
client.beta().organization().users().list(UserListParams::new().limit(10))
```

What you chain onto that expression decides how much you get. Adding `.await` returns one page of members. Adding `.auto_pager()` auto-pages, pulling later pages so that you can cover the whole organization. The Admin API is in SDK releases from August 26, 2026 on.